**Once I have a ZAK token, does it replace the signature when my bot joins through the Zoom Web SDK?**

It doesn't. The JWT signature, which authenticates your app to the Meeting SDK, is always required, and the ZAK token (Zoom Access Key, which authenticates the bot as a Zoom user) is passed in addition to it. For an authenticated join, put the token in the `zak` parameter of `ZoomMtg.join()`. The Zoom plugin in Anthropic's knowledge-work-plugins repository shows it this way:

```javascript
ZoomMtg.join({
  signature: signature,      // JWT signature (always required)
  sdkKey: clientId,
  meetingNumber: meetingNumber,
  passWord: password,
  userName: "Meeting Bot",
  zak: zakToken,             // ZAK token for authenticated join
  success: (success) => console.log('Joined'),
  error: (error) => console.error(error)
});
```

Alongside `signature` and `zak`, the call supplies `sdkKey`, `meetingNumber`, `passWord` (with a capital W) and `userName`.